**Sharing a Zoom whiteboard project**

Giving new users access to a Zoom whiteboard project is a `POST` request, while `GET` shows who already collaborates on the project and `PATCH` updates those collaborators. Removing someone requires `DELETE /whiteboards/projects/{projectId}/collaborators/{collaboratorId}`. The share, list and update requests go to a single Zoom Whiteboard API path, which the reference in the Zoom plugin for Claude gives in the plural form `/whiteboards/projects/{projectId}/collaborators`.